A ferry-ticket help desk on Claude Fable 5.2 needs the model to know what time it is and to keep answers short. Its developer renders the clock into the system prompt, puts the date in a tool description, and adds a per-turn nudge that is deleted afterwards.

All three rewrite what was already sent. Claude Fable 5.2 has preserved thinking, so the Claude API requires the `system` prompt, `tools` and earlier messages to match what produced each replayed `thinking` block. Running `prefix_diff.py` over captured requests reports each one:

```text
system[0] changed at char 53: "... Be concise." -> "... Be concise. Current time: 2026-09-02T15:04:05Z."
tools: lookup_order description changed at char 23: "...order by id." -> "...order by id. Today is 2026-09-02."
messages[2] (user) content[1] (text) removed: {"text":"<reminder>Answer in one sentenc...
```

The direction for a fix is append-only: leave the prompt, tool descriptions and sent messages unchanged.